**Adding elements around Claude Code's own drawing**

To keep something Claude Code draws, such as the spinner, and put extra content next to it, a JavaScript mod's `ui.render` hook nests Claude Code's drawing in a `Box` along with its own elements. Returning that drawing alone is also allowed. What the hook holds is a reference shaped `{ type: 'engine', ref }`, unless a later-running mod supplied its own tree. With `Box` and `Text` taken from `$.ui.resolve(e)`, the reference comes from awaiting `next(e)`:

```javascript
const theirs = await next(e)
return Box({ flexDirection: 'column', children: [theirs, Text({ children: ['under the spinner'] })] })
```